**I build a weekly "removed projects" report from Claude Compliance API 404s. One team lead insists a listed project is alive and well. Possible?**

Yes, when the project is in the new projects experience. The Compliance API doesn't return every such project, so a 404 for one of them is not evidence that the project, or any of its files, was deleted. Your report applies the usual reading, in which a 404 that names a previously known resource usually means it was permanently removed, and this is one of the cases where that reading fails. Label those rows as unconfirmed instead of removed, and don't mark the project's files as deleted on that basis either.